Mismatched email addresses block the move of course history from anthropic.skilljar.com, and Anthropic can't merge history from one email into another. The person can either earn the badges anew by passing the course quizzes in Claude Academy, or open a free Claude account under the Skilljar address and run the import there. The Skilljar import in Claude Academy requires the two emails to be the same.